`https://api.anthropic.com/v1/compliance/apps/sessions/local/{session_id}/messages` answers a `GET` with the transcript of one local session, such as Cowork or Claude Code running on a user's machine. It belongs to the Claude Compliance API, is limited to Claude Enterprise organizations, and needs a Compliance Access Key with the `read:compliance_user_data` scope. URLs, credentials, and personal data come back unmasked, so handle the output as sensitive.

```bash
curl --fail-with-body -sS \
  "https://api.anthropic.com/v1/compliance/apps/sessions/local/clls_01HxKpLmNoPqRsTuVwXyZaBc/messages" \
  -H "x-api-key: $ANTHROPIC_COMPLIANCE_ACCESS_KEY" \
  -H "anthropic-version: 2026-10-21"
```